**Before and after: repairing a `user.define_outcome` payload**

In Claude Managed Agents (beta header `managed-agents-2026-04-01`), the `user.define_outcome` event states a task together with a rubric for grading the result. Here is a first draft that breaks two rules:

```json
{
  "type": "user.define_outcome",
  "description": "Build a DCF model for Costco in .xlsx",
  "max_iterations": 30
}
```

The `description` is fine, since that field is where the task gets named. The draft omits `rubric`, which every outcome event must have. It also asks for 30 iterations, and the ceiling for `max_iterations` is 20.

The repaired version references a rubric file by ID:

```json
{
  "type": "user.define_outcome",
  "description": "Build a DCF model for Costco in .xlsx",
  "rubric": { "type": "file", "file_id": "file_01..." },
  "max_iterations": 5
}
```

A file is one of two options. The criteria can also travel inside the event, in the shape `{type: "text", content}`. Dropping `max_iterations` altogether is valid too, in which case the value is 3.

Once accepted, the event is echoed back with two fields that the sender did not write: `outcome_id` and `processed_at`.

If a request is rejected, the status code tells you which kind of repair to make:

| Status | `error.type` | What to change |
|---|---|---|
| 400 | `invalid_request_error` | The request is malformed or lacks a required parameter, so fix the payload. |
| 404 | `not_found_error` | The requested resource does not exist, so check the identifier. |
| 413 | `request_too_large` | The body is over the maximum allowed size, so shrink it. |